**`--remote` in the Claude Code CLI (deprecated)**

The `--remote` flag in Claude Code is a deprecated alias for `--cloud`. The alias covers the existing-session form of `--cloud` as well, so that form can be written with either name. A command using the deprecated flag looks like this:

```bash
claude --remote "Fix the login bug"
```

`--remote` is separate from `--remote-control`, a different flag that starts an interactive session with Remote Control enabled.